**`thread_not_found` (404)**

`thread_not_found` is the `error_code` of the 404 error that a continue request gets when the Claude API can't continue a message thread. Message threads are a Messages API beta (header `message-threads-2026-08-12`) in which a continue request sends only the new messages and the previous response `id`. The remedy is called a replay. Send the full conversation, including the new messages, in a new create request with `system` and `tools`, and set this field:

```json
"thread": {"type": "create"}
```